Asking questions about what a Zoom meeting contained and receiving AI-generated answers is the job of the feature called AI Query. A Windows app built on the Zoom Meeting SDK reaches it through one getter on the `IMeetingAICompanionController`, held in the variable `aiCtrl` in the Zoom plugin's example from Anthropic's knowledge-work-plugins repository:

```cpp
IMeetingAICompanionQueryHelper* queryHelper = 
    aiCtrl->GetMeetingAICompanionQueryHelper();
```

The pointer that this call returns gives access to AI Query, and its interface is `IMeetingAICompanionQueryHelper`.